**Is the Claude Tunnels API stable enough to build on, and do I need a special header?**

The Claude Tunnels API, whose endpoints sit under `/v1/tunnels`, is in research preview. Anthropic's API reference warns that it may change without a deprecation period, so you can't count on a deprecation window before the API changes. You do need a special header. Tunnels requests require the beta name `mcp-tunnels-2026-06-22`, sent in the `anthropic-beta` header, which is the header used for beta names:

```
anthropic-beta: mcp-tunnels-2026-06-22
```

That requirement covers the tunnel endpoints under `/v1/tunnels`, including the ones for tunnel tokens and tunnel certificates.